**Running Claude Code on my Mac with `--tools "default"`, I don't see `Glob` or `Grep`. Surely "default" means all the built-in tools? I was hoping for task tracking too.**

It doesn't mean all of them. With the Claude Code `--tools` flag, which restricts Claude's built-in tools, the value `"default"` selects the default set, and on macOS, Linux, and WSL that set omits `Glob` and `Grep`. Their absence on your Mac is expected.

For task-tracking tools, you opt in by naming them in `--tools`. The flag takes tool names as a comma-separated list in this form:

```bash
claude --tools "Bash,Edit,Read"
```